By default, whether Claude Code offers the Artifact tool (the tool that publishes session output as a private claude.ai web page) follows your account's availability. One settings file can remove the tool from all the sessions it covers, and a different file cannot restore it. That happens when any user, project, local or managed file contains `{"disableArtifact": true}`. The key `disableArtifact` is deprecated, and `enableArtifact` replaces it.